**Q: Since our offering is non-promptable, does the rule about keeping EFS customers out of our internal organization still bind us?**

Yes. The organization rule for Enterprise Frontier Safeguards (EFS) is the same for promptable and non-promptable offerings. All of your end customers are served from an external organization, kept separate from the organization your company uses internally. If you add a promptable offering later, it can share that external organization.

Two platforms use a different container. On Claude Models on Google Cloud (Google managed) you serve end customers from a separate project, and on Amazon Bedrock from a separate account. Both kinds of offering can share it. For a non-promptable offering on any cloud platform, also ask your account team which requirements apply before creating user profiles.